**Three hundred findings and one afternoon**

Mei is an application security engineer whose scanner reports far more issues than she can fix. She needs a way to decide which ones deserve attention first and which can wait.

Anthropic's "Cyber at the Frontier, Level 1" workshop addresses this in a part called "threat model first." A threat model, in this workshop, is a short document that tells a team which security findings matter. Participants have Claude interview them, and Claude then drafts that short threat model. The step comes before the "find and fix" part, in which participants work through the Claude Security plugin, so Mei would have a basis for sorting findings before she reads them. The workshop is free, virtual and 90 minutes long, and attendees leave with their threat model started.